An administrator for a live construction-estimate tool decides to tidy up old names in the Claude Console while Anthropic reviews a change to the app. One of the listed testers works at a customer and approved the connection that lets that customer's organization pay for its Claude usage.

Deleting that name has consequences. The tool is a Linked billing app, part of the Claude Platform OAuth beta, and the names are its **Test users** list. Removing a test user ends every connection to the app that this person approved. During a live app's change review, those can include a connection to a customer's organization.

Before removing anyone, the administrator should find out which organizations that person connected. New requests that bill those organizations typically stop within about 10 seconds, so the construction customer would notice quickly.